**Q: We run several programs and have never built a dashboard. With Claude doing the heavy lifting, where do we begin?**

Start with a single dashboard that covers your most important program or campaign. Visualization capacity is best built incrementally, even with Claude creating the files, because organizations that attempt everything at once often abandon the effort when it becomes overwhelming.

Pick the one program, upload its data as an XLSX or CSV file, and ask Claude for a dashboard on that program alone. Check that code execution and file creation is enabled in settings so Claude can produce a working Excel file. The other programs can follow once updating this first dashboard has become an effortless routine.